**How can I prove that the egress gateway on my self-hosted Claude Managed Agents server really keeps secrets out of the sandbox and still lets calls authenticate?**

Start a session with the vault that holds the environment variable credential, then have the agent run two commands. For a credential called `GITHUB_TOKEN` that lists `api.github.com`:

```bash
printenv GITHUB_TOKEN
curl -sS -H "Authorization: Bearer $GITHUB_TOKEN" https://api.github.com/user
```

From `printenv` you should see a placeholder beginning with `cma_ph_`, which shows that the variable doesn't contain the real token. The `curl` call should return the profile of the GitHub account that owns the token. It succeeds because the gateway, the proxy between the sandbox and the internet, substituted the real token for the placeholder.